**How the support-desk as-tool run scored its changes**

To compare designs, the as-tool example run in the single-agent-loop-kit's support-desk example needed one main metric, and the person running it asked to reuse the existing eval. That eval pushed whole conversations through `app.new_conversation` and checked two things: the actions the backend logged and the words the customer received. Seventeen tasks were in it on the 2026-10-09 audit date, tagged by subagent, with the last five (t13 to t17) acting as break checks. The plan, `PLAN.md`, therefore recorded task completion on `evals/golden.jsonl`, run by `evals/run_eval.py`, as its metric.